**Self-check: true or false on per-message effort availability**

Per-message effort is the Messages API beta in which a `system` message with empty `content` and a level in `output_config.effort` changes Claude's effort mid-conversation. Judge each statement, then read the answer.

**1. A Managed Agents session can lower its effort with such a message.**
False. The feature is unavailable in Managed Agents. Effort for a session is set by overriding the agent's model settings.

**2. "Amazon Bedrock" and "Amazon Bedrock (`bedrock-runtime`)" share one model list.**
False. They are listed separately. Amazon Bedrock supports just three models in the beta, which are Claude Opus 5.5, Claude Mythos 5.1 and Claude Fable 5.1, while `bedrock-runtime` has its own list of six.

**3. Claude Haiku 5.5 supports the feature on Microsoft Foundry (hosted on Azure).**
True. It is one of five models there, alongside Claude Sonnet 5.5, Claude Sonnet 5.6, Claude Opus 5 and Claude Opus 5.5. Microsoft Foundry (hosted on Anthropic) supports ten models, so the Azure-hosted set is the narrower one.

**4. Claude Sonnet 5.6 has the feature on every listed platform.**
False. It is on the `bedrock-runtime` list but not on the three-model Amazon Bedrock list.

**5. Exactly one model has the feature on every listed platform.**
True. Claude Opus 5.5 supports it on the Claude API, on Google Cloud whether Anthropic managed or Google managed, on both Microsoft Foundry hostings, on Amazon Bedrock, on Amazon Bedrock (`bedrock-runtime`) and on Claude Platform on AWS. No other model appears on all of those lists.